**Questions and answers on the SEC Filings Data Extraction Reference**

*What is it, and where is it kept?*
It is the file `references/sec-filings.md`, belonging to the 3-statement-model skill of the model-builder agent plugin in Anthropic's GitHub repository anthropics/financial-services.

*Should it be consulted for every model?*
No. It is for templates that specifically require pulling data from SEC filings, meaning 10-Ks and 10-Qs. When a template already provides the data, or relies on other data sources, the reference is not needed.

*What procedure does it set out?*
Six steps for populating a template with public company data. The filing is located first, its currency is identified second, and the financial statements are opened third. Filing line items are then mapped to model line items, supporting detail is drawn from the notes, and the historical data requirements are met.

*Which currencies does it help recognize?*
Seven. The US Dollar shows as $ or USD, the Euro as € or EUR, and the British Pound as £ or GBP. CHF marks the Swiss Franc, while CAD or C$ marks the Canadian Dollar. The Japanese Yen is listed as ¥ or JPY and the Chinese Yuan as ¥, CNY or RMB, so the ¥ symbol is shared between those two.

*Is the currency enough to read the numbers?*
The extraction checklist pairs currency with scale, asking whether figures are in thousands or millions.

*What else does the checklist gather beyond the statements themselves?*
It calls for the debt maturity schedule from the notes, for depreciation and amortization (D&A) detail or useful life assumptions, and for a record of any non-recurring or one-time items to normalize.